**Q: Where's the button to hook up a GCS bucket for EFS on Claude Platform? And what if Google isn't selectable?**

Go to the [Data retention](https://platform.claude.com/data-controls/retention) page in the Claude Console and select **Organization** at the top. **Connect storage** is there. It's the way to connect customer-owned storage for Enterprise Frontier Safeguards (EFS, in beta) on Claude Platform. Confirm that you can select **Google Cloud Storage** under it. If you can't, contact your Anthropic account team before you start any of the setup, including the first part, which is checking your Google Cloud organization policies.